# Code review: the scope check in an MCP server

**Context.** A Python MCP (Model Context Protocol) server on an HTTP-based transport implements the authorization specification, version 2026-07-28. The team's own scope design has a broad scope, `files:admin`, that implies `files:write`. The submitted check:

```python
def token_is_sufficient(token_scopes: set, required: set) -> bool:
    return required <= token_scopes
```

**Comment 1, blocking.** This compares names literally, so a token holding `files:admin` is rejected for an operation that needs `files:write`. Servers MUST account for scope hierarchies, in which a broader scope implies narrower ones, when deciding whether a token is sufficient. Expand the token's scopes first:

```python
IMPLIES = {"files:admin": {"files:write"}}

def token_is_sufficient(token_scopes: set, required: set) -> bool:
    effective = set(token_scopes)
    for scope in token_scopes:
        effective |= IMPLIES.get(scope, set())
    return required <= effective
```

This version expands one level, which matches the map shown.

**Comment 2, blocking.** A correct scope comparison does not finish the security work. Implementations MUST follow the specification's normative Security Considerations. Please confirm that the design was checked against each topic: token audience binding and validation, token theft, communication security, authorization code protection, mix-up and confused deputy attacks, open redirection, and Client ID Metadata Document security.

**Comment 3, reply to the author's question.** The pull request asks whether an MCP authorization extension must be adopted before release, and whether adopting one later would break this code path. Extensions are optional, so each implementation chooses whether to take them up. They are also additive: they bring new capabilities and leave core protocol functionality unmodified and unbroken. The two blocking comments concern core requirements and apply either way.